Workload Identity Federation removes the API key from application code that calls the Claude API. The application constructs its Anthropic SDK client without one and makes calls as usual. Behind those calls, the SDK attaches the federated access token, which it obtained by exchanging a JWT from your identity provider, to every request. It also reruns that exchange ahead of the token's expiry, so the application does not have to request replacements itself.